The diff viewer and the preview pane of the Claude Code desktop app both changed in the redesign of April 2026. Anthropic rebuilt the diff viewer for performance on large changesets, making it faster. The preview pane was expanded: in addition to running local app servers, it now opens HTML files or PDFs inside the app.